**`BetaToolChoiceTool` and `BetaToolChoiceNone` in the Claude Messages API (beta)**

`BetaToolChoiceTool` is the variant of the `tool_choice` parameter that directs the requested model to one specific tool, identified by `tool_choice.name`. `BetaToolChoiceNone`, sent as `{"type": "none"}`, does the opposite: the model is not allowed to use tools at all. Both are options of the beta `POST /v1/messages` endpoint, alongside the `"auto"` variant (the model decides) and the `"any"` variant (any available tool).

```json
{
  "tool_choice": {"type": "none"}
}
```